When a developer runs Claude Code in the terminal or VS Code with other credentials, or without signing in to the organization at all, none of the organization's centrally administered settings take effect. Administrators of Claude Desktop third-party (3P) organizations who want to close this gap must place a small managed settings file on the computer, and they should expect Claude Desktop to stop working on any computer that has it. The file is needed because sign-in is voluntary and can't be enforced from the Enterprise Admin Console itself.